**What is the RocketReach thing I see in the Claude marketplace?**

RocketReach is a plugin listed in the Claude marketplace. It provides a one-click RocketReach MCP server integration, and its listing names two places where it works: Claude Code and Cowork. The plugin is aimed at finding people and companies and getting contact details for them. It comes with five components, named build-list, enrich-company, enrich-person, prospect and verify-email, which cover list building, company and person lookups, plain-English prospecting and email checks. The marketplace page has an "Add to Claude" button for installing it.